**BetaAbstractComputerToolset20260801 in TypeScript**

`BetaAbstractComputerToolset20260801` is the beta base class that Anthropic's TypeScript SDK provides for the computer use tool on Claude Platform. You subclass it to write a driver, the code that operates a desktop for Claude. The class is exported from `@anthropic-ai/sdk/helpers/beta/toolsets`, which also exports the option, context and result types a driver uses. The subclass constructor takes toolset options, defaulting to an empty object, and forwards them to the base class. `Display` below is your own desktop wrapper.

```typescript
import {
  BetaAbstractComputerToolset20260801,
  type BetaComputerCursorPositionResult,
  type BetaComputerToolsetOptions,
  type BetaScreenshotResult,
  type BetaToolsetCallContext
} from "@anthropic-ai/sdk/helpers/beta/toolsets";

class MyDesktop extends BetaAbstractComputerToolset20260801 {
  constructor(private display: Display, options: BetaComputerToolsetOptions = {}) {
    super(options);
  }
}
```